**Q: Am I right that if one person on our team nails a process in Claude for Excel or Claude for PowerPoint, we can save it and rerun it later instead of rebuilding it?**

Yes, and the feature for this is called a skill. In the Claude for Excel and Claude for PowerPoint add-ins, skills turn complete workflows into a one-click action. Anthropic gives two examples: someone on the team figures out the right way to run a variance analysis, or the right way to compose a client deck using the firm's template. Saving that process as a skill makes it instantly repeatable for the future, in Anthropic's description.